**Eight languages for one async tool program**

Python, TypeScript, C#, Go, Java, PHP, Ruby and Rust each have a ready program for async tools on the Claude Messages API. To assemble one, copy its five parts into a single file in order. Expect the same omissions as in the sample Python loop, including progress updates, user messages after the first, and server tool cases. A Go team, for example, appends `?sdk_languages=go` to the page's URL, and a C# team appends `?sdk_languages=csharp`. The page is the docs tutorial "Build an async tool loop".